Cache reads, the prompt tokens that Claude Platform prompt caching serves from the cache, are where two newer models differ most in price from their predecessors. Claude Sonnet 5.5 matches Claude Sonnet 5 on every price except this one, which is half as much. Claude Opus 5.5's token prices sit below those of Claude Opus 5, and the reduction is largest for cache reads.